**Full model list for `inference_geo` on the first-party Claude API, please.**

Data residency, which lets you choose where inference runs through `inference_geo`, covers 18 models on the Claude API. The Messages API and Claude Managed Agents share one identical list:

- **Fable:** Claude Fable 5.2, Fable 5.1, Fable 5
- **Mythos:** Claude Mythos 5.2, Mythos 5.1, Mythos 5, Mythos Preview
- **Opus:** Claude Opus 5.6, Opus 5.5, Opus 5, Opus 4.8, Opus 4.7, Opus 4.6
- **Sonnet:** Claude Sonnet 5.6, Sonnet 5.5, Sonnet 5, Sonnet 4.6
- **Haiku:** Claude Haiku 5.5

Models older than the Claude 4.6 generation return a 400 error when a request includes the parameter. Other platforms, such as Claude Platform on AWS, have shorter lists.